Better-looking AI output raises the worth of a person's ability to judge it critically, whether that judgment happens inside the chat or by some other route. A reader might expect the skill to matter less as models improve at producing polished results, but Anthropic argued the opposite in February 2026. That position appeared in the AI Fluency Index, its Education Report on how people collaborate with Claude in Claude.ai conversations.